# How to handle the tunnel token with `/create-docker-mcp-tunnel`

The `/create-docker-mcp-tunnel` command in the mcp-tunnels plugin sets up an Anthropic MCP tunnel with manual credentials. These steps cover getting those credentials and storing them. `$DIR` is the deployment directory.

**1. Create the tunnel.** In the Claude Console sidebar, go to Manage → MCP tunnels → New tunnel and name it. Leave "Set up programmatic access" off. Open the tunnel and copy two values from its Connection section: the Domain, which looks like `abcd1234.tunnel.anthropic.com`, and the Token, which appears after you click the eye icon.

**2. Give Claude only the Domain.** The token is a secret that authenticates the outbound tunnel connection. The command instructs Claude not to ask for it in the chat, so it stays out of the transcript.

**3. Let Claude create the directories and the `.env` file.** Docker Compose loads `.env` automatically, and the file survives reboots, which a shell `export` does not.

```bash
mkdir -p "$DIR"/{config,data}
```

```
TUNNEL_DOMAIN=<the domain from step 1>
TUNNEL_TOKEN=PASTE_TUNNEL_TOKEN_HERE
```

```bash
chmod 600 "$DIR/.env"
printf '.env\ndata/\n' > "$DIR/.gitignore"
```

**4. Replace the placeholder yourself** with the real token. The alternative is `export TUNNEL_TOKEN='eyJ...'` in the shell that runs Compose.

**5. Let Claude confirm and load the values.** The first line checks the token without printing it; the second loads `.env` into the shell for the OpenSSL and configuration steps.

```bash
cd "$DIR" && grep -q '^TUNNEL_TOKEN=eyJ' .env && echo "token looks set" || echo "token NOT set — edit .env"
cd "$DIR" && set -a && . ./.env && set +a && echo "domain: $TUNNEL_DOMAIN"
```